# Lecture Excerpt: Paying for Time in the Claude Prompt Cache

Let us start with why this topic deserves an hour. An agent on the Claude API resends its whole conversation on each turn, and prompt caching reprices the part already seen. Anthropic found no bigger cost lever on any model or benchmark it measured; with high hit rates, agent loops became several times cheaper. The sturdy setup is one explicit breakpoint on the static prefix plus top-level automatic caching for the tail of the conversation.

Now, a cached prefix has a lifetime, its TTL. You can take the default, whose write costs 1.25x base input, or the 1-hour duration at 2x. On a prefix of 100,000 tokens, that is the equivalent of 125,000 versus 200,000 input tokens for one write. The extra 75,000 buys nothing unless it prevents misses, which is why the longer duration targets loops that wait on people between turns. If your users vanish for more than an hour, the entry expires regardless and you have paid more than the default.

Someone asked how to measure the wait. Time it from the start of one request to the start of the next, because the model's generation time uses up the TTL as well.

Then look at the whole distribution. Picture nine gaps of one minute and one of ninety-one. The average is ten minutes, yet no gap resembles ten minutes, and the long one exceeds even an hour. An average would steer you wrong.

There is a third option for pauses well short of an hour: a keep-alive request with `max_tokens: 0`. It can beat the 1-hour duration, especially on models with the cheapest cache reads. Read prices differ by model, so compute with yours.